**Where in the response do I find the tokens a summarization call used? The usual fields show nothing.**

Look in `usage.iterations`. A Claude Messages API request that carries `"compaction": {"type": "summarize"}` (on-demand compaction, in beta with the `compact-2026-09-04` header) returns a summary block and no reply. With no reply generated, the top-level `input_tokens` and `output_tokens` both come back as zero. The summarization call is reported as the `compaction` entry inside `usage.iterations`.

For a conversation total, sum over the `usage.iterations` entries and ignore the top-level pair. A total built from the top-level fields leaves out every summarization call and comes out lower than what the conversation consumed.